**`max_content_tokens` and `user_location` pick one value per thread**

`max_content_tokens` (a cap on fetched content for `web_fetch`) and `user_location` (search localization for `web_search`) are not combined across agents in a Claude Managed Agents (beta) multiagent session. A thread resolves each setting in this order:

1. the thread's own tool configuration, if the value is set there
2. the agent that called it
3. the current configuration of the session's agent

Domain lists work differently, because all that apply are enforced together.